**Worked example: drafting one weekly preview**

Suppose an analyst's coming week holds an earnings report from a covered company, a conference and a CPI release. The `catalyst-calendar` skill, from the equity-research plugin in Anthropic's anthropics/financial-services repository, tells Claude to generate a forward-looking summary each week. Its first part uses this template:

```
**This Week's Key Events:**
1. [Day]: [Company] Q[X] earnings — consensus [$X EPS], our estimate [$X], key focus: [metric]
2. [Day]: [Event] — why it matters for [stocks]
3. [Day]: [Macro release] — expectations and positioning
```

The earnings report fills line 1 with consensus earnings per share (EPS), the team's own estimate and the metric to focus on. The date deserves a check first, because the skill warns that earnings dates shift and should be verified against company investor relations (IR) pages and Bloomberg/FactSet closer to the date. If this company has pre-announced before, positively or negatively, it is also one to track for pre-announce risk.

The conference takes line 2, with an explanation of why it matters for specific stocks.

CPI goes on line 3, with expectations and positioning. It belongs to the skill's macro category, together with Fed meetings (FOMC dates), the jobs report, GDP releases, decisions from central banks such as the ECB and BOJ, and geopolitical events with market impact.

Part two, the Next Week Preview, gives an early heads-up on important events that are coming. Part three, Position Implications, names the events that could move specific positions, any recommended pre-positioning, and risk management ahead of binary events, meaning events with two possible outcomes.